**An extra entry under Certificates showed up on our MCP tunnel's page in claude.ai after setup ran. Harmless duplicate, right?**

No. If this Claude Enterprise install worked before, and an Owner (Owner or Primary Owner) sees under **Certificates** that setup added a new certificate authority (CA), the CA that the install had stored was lost. Setup keeps a CA that it finds in the `mcp-tunnel` Secret on Helm or in `data/` on Docker Compose, so a fresh one points to a loss. The repair is to switch the install over to the CA that setup added. Don't begin by revoking the old entry, because requests fail immediately on any install that still uses a revoked CA. For a research preview tunnel, this repair applies only on release 3.0.0 or later.